**Three user roles in the employment-legal plugin, compared**

During setup, the cold-start-interview skill of the employment-legal plugin (in Anthropic's claude-for-legal repository) has Claude ask who will use the plugin day to day. The answer determines the work-product header, the label placed on every termination memo, handbook draft and investigation summary, and it determines what Claude tells the user next.

| | 1. Lawyer or legal professional | 2. Non-lawyer with attorney access | 3. Non-lawyer without regular attorney access |
|---|---|---|---|
| Who fits | Attorney, paralegal, legal ops under attorney oversight | Founder, business lead, contracts manager, HR or procurement, with an in-house or outside attorney to consult | Someone handling the matter themselves |
| Header | Privilege header | "research notes, review with counsel" | "research notes, review with counsel" |
| One-time non-lawyer explanation | No | Yes | Yes |
| Pointers for finding a lawyer | No | No | Yes |

Roles 2 and 3 keep every feature: research, review, drafting and tracking. The skill has Claude tell them a single time, rather than on each output, that two things differ. Results arrive as research for an attorney to review instead of verdicts such as "GREEN — sign it", and Claude pauses before steps with legal consequences.

Only role 3 receives the referral guidance. The skill names the professional regulator as the place to contact, because most offer a lawyer referral service as the fastest starting point. That means the state bar in the US, the SRA or Bar Standards Board in England & Wales, and the Law Society in Scotland, Northern Ireland, Ireland, Canada and Australia. Small businesses are also pointed to local law school clinics and equivalents like SCORE mentors in the US, and individuals to legal aid organizations.